**Does moving to the unified HIPAA configuration wipe local Cowork work?**

*Asked by an experienced admin:* We've been on the earlier HIPAA configuration for Claude Code (local mode) and Cowork (local mode). I heard the switch to unified triggers a purge of local tasks.

The move itself doesn't delete local work. Going from the earlier (local mode) HIPAA configuration to the unified HIPAA configuration on Claude Enterprise leaves members' local work in place. What doesn't change is the cleanup already running on their computers: it continues after the move. That cleanup can permanently delete Cowork (local mode) tasks, from local Cowork sessions in Claude Desktop, once they have been inactive for 30 days or for the cleanup period you set. Inactive tasks can therefore still be removed.